To catch encryption-key trouble early, a developer at a drone-mapping firm wrote a monitor that watches for transcripts reported as `not_captured`. The key went offline, transcript pulls failed, and the monitor stayed silent.

The monitor watched the wrong signal. The Claude Compliance API does not use `not_captured` for an unusable customer-managed encryption key under any circumstances. The messages endpoint for local sessions (those run on users' machines) instead returns a 503 reading "Captured content is temporarily unavailable. Try again shortly." That wording is identical when the cause is a passing fault, so one response cannot reveal which case applies.

Repetition is the only clue. The monitor should count these 503s per organization. When they keep recurring on the messages endpoint for an organization with a customer-managed key, treat the error as persistent: halt the walk through that organization's transcripts and look up the key's status in your key management service.